A plain string goes in and an object comes out: a Python request to create a Claude Managed Agents dream with `model="claude-opus-5-6"` gets the model back in the form shown below. The response to this memory-curation request (research preview on the Claude API) also repeats the `inputs` and `instructions` that were sent. Token consumption is tracked by `input_tokens`, `output_tokens`, `cache_read_input_tokens` and `cache_creation_input_tokens`, which all begin at 0 and sit in the `usage` object of the `dream` resource.

```json
"model": { "id": "claude-opus-5-6" }
```